**Helm hook error installing an MCP tunnel: can I wipe the namespace and retry?**

*My Claude Enterprise MCP tunnel install failed with a hook error. My usual move is to delete the namespace and start clean. Any harm?*

There can be, so leave both the `mcp-tunnel` Secret and its namespace in place. That Secret may hold a certificate authority (CA) that is already on the tunnel.

Read the setup Job's log and correct the error it reports, using the list of setup errors:

```bash
kubectl -n mcp-tunnel logs job/mcp-tunnel-setup
```

If the Job's pod never started, correct whatever this command names:

```bash
kubectl -n mcp-tunnel describe pod <pod>
```

Afterward, run setup again. That procedure tells you when `helm uninstall` is appropriate.